**Same PNG, two outcomes: accepted as a normal image, refused by the browser use toolset**

*A big full-screen capture works when I attach it to an ordinary Claude message. Returned as a tool result in my browser agent, it fails. Bug?*

That difference is expected. For ordinary image input, Claude resizes an oversized image automatically, up to the API's request limits, unless the image opts into an error. Screenshots and zoom images that you return to the computer use and browser use toolsets are an exception. When a `tool_result` image (the image your application sends back after running a tool action) exceeds the model's limits, the Claude API rejects it with a validation error and does not resize it. Shrink the capture in your application before returning it, and scale Claude's coordinates back to your screen afterward.